After Ines changed her Model Context Protocol (MCP) server to hang up during long document-indexing jobs, the access logs filled with clients coming back again and again in rapid succession.

SEP-1699, created on 2025-10-22 for the Streamable HTTP transport, anticipates this. To prevent clients from reconnecting or polling excessively, a server SHOULD send a server-sent event (SSE) with a `retry` field that indicates how long the client should wait before reconnecting. Clients MUST respect that `retry` field. Ines adds an event carrying `retry` before her server disconnects, so that compliant clients pace their reconnection attempts and stop hammering the server. Sending the field is a recommendation for servers, while honoring it is mandatory for clients. As SEP-1699 is a Final historical record, the current MCP specification has the authoritative requirements.